Measured per completed task, a cheaper attempt helps only if it still finishes the job. Anthropic's coding runs showed this for one Claude API setting: tightening it lowered spend per attempt, but it truncated a large share of attempts, few of which were solved. Solves fell in proportion to the spend, which left the cost of each solved task no better. The setting was `max_tokens`, the cap on response length, which works as a backstop and not as a cost control.